"What is the least code I can change?" asks the maintainer of a hiking app. His trail assistant resends one long regional trail guide to Claude with every question, and he would like the repeat sends to cost less without restructuring how he builds requests.

Automatic caching, the simplest way to use prompt caching in the Claude API, takes one added parameter. In the TypeScript SDK he passes `cache_control: { type: "ephemeral" }` at the top level of `client.messages.create`, next to `model` and `max_tokens`. The API then caches the last cacheable block of the request, so he does not pick a block himself.

```typescript
const response = await client.messages.create({
  model: "claude-opus-5-6",
  max_tokens: 16000,
  cache_control: { type: "ephemeral" }, // top level
  system: trailGuideText,
  messages: [{ role: "user", content: "Which loops are under five miles?" }],
});
```

The first request still costs full price; the saving comes on later ones.